# Worked example: one expense lookup, three places to run the code

A team wants Claude to check 20 employees' expenses by writing code that calls an expense lookup function. This is the programmatic tool calling pattern. The lookup reaches an external service over the network.

**First version: local execution.** The team hands Claude a code execution tool and describes the lookup function. When Claude sends code, the application runs it locally, where the function is defined. This is client-side direct execution. The application barely changes, and the team controls both environment and instructions. In exchange, untrusted code executes with no sandbox, and tool calls can be a route for code injection.

**Second version: the team's own sandbox.** The code moves into a sandboxed container with security restrictions, here no network egress. Claude's view of the approach is unchanged in this self-managed sandboxed execution. The lookup needs an external resource, though, so the team must add a protocol that runs those tool calls outside the sandbox.

**Third version: the Claude API feature.** Using the code execution tool at `code_execution_20260120` or later with a supported model such as Claude Opus 5.6, the script runs in a container that Anthropic manages. Execution pauses for the lookup, and the application answers with a message containing only `tool_result` blocks. The `caller` field lets the team confirm that a call came from code. These are the same sandbox containers that code execution uses, so container data such as execution artifacts and outputs is retained for as long as 30 days.